Where would signs of an intruder show up after a Claude Enterprise MCP tunnel is compromised? Search for unrecognized activity in the logs that the engineer saved from the tunnel stack, and in the logs that your MCP servers keep. That review comes after the report to Anthropic. Suppose the Owner tried to revoke a connect token on the archived tunnel and the attempt failed: the failure goes into the report, which you make by contacting your Anthropic account team.